The `zoom-rtms` skill in the partner-built Zoom plugin for Claude lays out a four-step path for newcomers to Zoom Realtime Media Streams (RTMS). Connection Architecture comes first and covers the two-phase WebSocket design. SDK Quickstart follows as the recommended and fastest way to receive media. Manual WebSocket gives full protocol control without the SDK, and Media Types covers audio, video, transcript, chat, and screen share. Zoom's RTMS SDK references are at https://zoom.github.io/rtms/js/ for JavaScript and https://zoom.github.io/rtms/py/ for Python.